Three to ten related changes is the group size Claude is told to use when applying tracked changes to a .docx file. Working in groups of that size keeps debugging manageable, since errors are easier to isolate in a small group, lets progress happen incrementally and stays efficient. One script implements each group, and testing happens before the next one starts. The docx skill shown in Anthropic's November 19, 2025 article on how to create Skills calls this its "Batching Strategy" for the redlining workflow.